The /alts-brief skill in Anthropic's Claude for Financial Advisors plugin tells Claude to keep any citation that a platform read returned after a value. The citation stays beside that figure, or in a numbered note under the table that the figure points to, and it is never moved to another figure or dropped. It always names its platform and keeps its citation id and page. Claude carries it in the form the read gave, adds the platform's name where that form lacks it, and shortens nothing except the document's name.